The session tool runner (`client.Beta.Sessions.Events.NewToolRunner`) for Claude Managed Agents should be used from the latest release of the Go SDK. The runner's job is to execute custom tool calls that are allowed, but an older runner can execute a call that was denied. The SDK is installed with the following command.

```bash
go get github.com/anthropics/anthropic-sdk-go/v2
```